An organization that already has a commitment with Anthropic can buy partner software that can count toward that commitment. The software in question runs on Claude and covers areas including legal, finance and engineering work. Anthropic's partners offer it through the Claude Marketplace, under the heading "Buy agents and products," which also lists products such as Checkmarx and Cyera.